**`diagnostics: null` is not a cache hit**

`diagnostics: null`, returned by cache diagnostics on the Claude API, means the two compared requests did not diverge before the last cache breakpoint. It stops short of confirming a hit; the `usage` field `cache_read_input_tokens` is what reports tokens served from cache. A different shape, `{"cache_miss_reason": null}`, has a separate meaning: the comparison was not ready, and the next turn is the place to look. Cache diagnostics is opt-in through a `diagnostics` object on every request and exists only on some platforms.